Google OAuth on a Vertex AI connection in Claude Desktop on 3P (third-party) is covered by four settings: a login hint, scopes, a client secret and a client ID. The login hint is set through `inferenceVertexOAuthLoginHint` and the scopes through `inferenceVertexOAuthScopes`. The client's secret and ID are `inferenceVertexOAuthClientSecret` and `inferenceVertexOAuthClientId`. In every name, `OAuth` is written with a capital O and a capital A. Each of these Connection keys is badged for the Admin Console.